Two crashes appeared in a bedtime-story app on the same afternoon. One came from an ID-logging helper that was handed a content block. The other came from the same helper receiving the finished message after text was shown word by word. Both tracebacks ended in `AttributeError` on `_request_id`.

In the Anthropic Python SDK, `_request_id` is readable on the top-level object that a method such as `client.messages.create()` returns. A nested object, or a message assembled from a stream, raises `AttributeError` when it is read. The first fix is to pass the helper the top-level message. The second is to ask the stream itself: within a `with client.messages.stream(...) as stream` block, the ID is `stream.request_id`, spelled without the leading underscore.

```python
with client.messages.stream(
    max_tokens=1024,
    messages=[{"role": "user", "content": "Tell a story about a sleepy fox."}],
    model="claude-opus-5-6",
) as stream:
    print(stream.request_id)
```